Programmatic access, preferred over manual credentials, authenticates the stack of an MCP tunnel on Claude Platform (research preview) to the Tunnels API through Workload Identity Federation. You configure federation when creating the tunnel. From then on the stack, the components you run in your network, mints short-lived API tokens from your identity provider and fetches the tunnel token automatically. Three things must be in place: permission to manage federation rules, a registered OIDC issuer, and a federation rule carrying the `workspace:manage_tunnels` scope.